One token's dollar value in the books looks odd to a tax preparer, who suspects that somebody on the client's team replaced the price by hand. The TRES Finance Asset Fiat Values report can confirm it. As the tres-report-advisor report catalog in the TRES Finance plugin for Claude Code explains, if Price Source = "manual", the price was user-overridden. He exports the report, finds the asset's rows and reads the Price Source column.

This is a fiat value discrepancy investigation, one of four uses that the catalog lists. The report also serves to verify pricing against external sources, to give audit evidence of the exact pricing used, and to compare prices across platforms.